When someone should no longer belong to an organization, an integration can remove that member through the Claude API. The request uses the `DELETE` method, and its path ends in the member's User ID, as in `/v1/organizations/users/user_01WxYzAbCdEfGhJkMnPqRsTu`. The general form of the call is `DELETE /v1/organizations/users/{user_id}`, and this operation is the Remove User endpoint, one of the API's beta organization endpoints.